**Q: I've cleaned up my desktop plenty of times and it's always a mess again soon after. Is Claude just a one-off fix too?**

It doesn't have to be. After Claude organizes your files in Claude Desktop, you can ask it to set up folder conventions, meaning simple rules you can maintain yourself about where things belong. A single cleanup deals with today's pile, while a system keeps the desktop tidy afterward. Try a follow-up in the same conversation:

```
Set up a Downloads folder too, and show me a simple system for where new files should go so this doesn't pile up again.
```